**Messages the SDK thread helper lets go of**

The SDK thread helper for Claude's message threads (beta) doesn't keep the messages passed to a call in two situations. One is a response with `stop_reason: "refusal"`, after which the application should send a rephrased message. The other is a call that fails before any response starts, with an API error for example. In that case the helper has dropped those messages, and the application must send them again.